# Decision Guide: Is This Demand Letter a New Matter?

The `/demand-received` skill in the litigation-legal plugin of Anthropic's claude-for-legal repository holds that the mistake to avoid with inbound demand letters is handling them all the same way. By its account, a small fraction call for escalation and most need only a structured response or a holding letter. One way it tells letters apart is the portfolio cross-check, a search of the matter log `_log.yaml`.

The search looks for three things. A direct match is a matter with the same counterparty. A type match is a similar kind of matter with this counterparty in the past, and closed matters count because they inform pattern. Subject overlap means a matter that might be the same dispute, such as one about the same contract, product or project.

| Finding | What the skill tells Claude to do |
|---|---|
| Direct match, active matter | Flag it as almost certainly the same matter and recommend adding the letter there instead of opening a new one. Update `related_matters` if it is a tangent. |
| Direct match, closed matter | Flag that the counterparty is back. The user decides whether the dispute is new (open a new matter) or resurrected (reopen or amend). |
| Type match | Note it as precedent or context. It is probably a distinct matter, but it informs the response strategy. |
| No match | Regard the demand as novel and treat it as fresh. |

Once the triage is finished, the user picks the route. A new matter goes to `matter-intake` and a counter-demand goes to `demand-intake`, each with its fields already filled in. A link to an existing matter is recorded by updating `related_matters` in the log. A standalone demand ends there, with nothing further to do.